Inference hooks, available only to Claude Enterprise organizations, put a verdict timeout on each call that Anthropic makes to the AI security server, the HTTPS service that answers allow or deny for governed requests. An administrator picks a value from 1 to 10,000ms, and 5,000ms applies by default. The clock runs across the whole exchange: opening the connection, the TLS handshake, sending the request and receiving the response. Tool call frames are held to this same timeout.